# How Claude for Government decides who a person is

A person joins a Claude for Government tenant in one of two ways: by signing in, or through the agency's directory. In both cases the identity provider supplies the information that matters.

## At single sign-on

Claude for Government identifies the person from what the identity provider returns. The email address typed at sign-in doesn't determine the account, so someone who types an alias doesn't end up with a second account. The outcome differs for a separate identity in the provider that has its own email address: it gets its own account when the tenant's routing rules, which place people in organizations, place it.

The returned fields are expected under default names:

| Field | OIDC default claim | SAML default |
|---|---|---|
| Email | `email` | the common attribute names |
| First name | `given_name` | `firstName` |
| Last name | `family_name` | `lastName` |

When a provider uses other names, the tenant administrator opens the **Attribute mapping** panel in the OIDC or SAML section of the single sign-on settings.

## Through the directory

SCIM, the standard protocol for pushing users and groups to a connected service, creates, updates, and deactivates accounts in step with the directory. A tenant may go without it, in which case users are created the first time they sign in. With SCIM connected, first sign-in still creates an account for a person the directory has never sent, provided a sign-in rule covers them.

For users whom the directory manages, the directory is the authority on email. The address shown in Claude for Government is kept in step with the directory, and the email in the sign-in token is ignored.